The view-pdf skill in Anthropic's pdf-viewer plugin supports ten annotation types, each placed with its own key properties:

```
highlight, underline, strikethrough   rects
note, freetext                        x, y, content
rectangle, circle                     x, y, width, height
line                                  x1, y1, x2, y2
stamp                                 x, y, label, color?, rotation?
image                                 imageUrl
```

A `note` is a sticky-note comment, and `freetext` is visible text on the page. A `line` draws lines or arrows. A `stamp` applies labels such as APPROVED, DRAFT or CONFIDENTIAL, and the question marks show that its `color` and `rotation` are optional.